Reviewing how a Telnyx AI assistant's configuration differs between two snapshots means checking whether the model, the tags or the webhook timeout changed. In the Telnyx AI plugin from the Claude marketplace, the skill that makes this comparison on two synthetic configuration snapshots is assistant-diff. It is intended for configuration review only and is not meant for assessing how the assistant performs in conversations.